Tomasz, a network engineer at a logistics company, is updating the diagram of which systems talk to which. He needs to draw the arrows for Claude Desktop on the company's third-party (3P) deployment, where staff use the bundled SharePoint access.

A built-in MCP server, meaning one that ships inside Claude Desktop on 3P, runs as a local process on each user's device. It calls the data provider directly from that device, so the first arrow goes from the laptop to the provider, and no data or tokens pass through Anthropic's infrastructure. A second arrow is still needed. Whatever Claude reads through the connector becomes part of the conversation, and the conversation goes to the organization's inference provider. A SharePoint document that Claude opens therefore travels onward to that provider as conversation content.